SonarSource's SonarQube plugin for Claude has coverage that spans five areas: code smells, duplication, complexity, SAST (static application security testing) and secrets detection. That coverage extends across 40+ languages. The plugin's purpose is to enforce SonarQube code quality and security automatically in the agent coding loop, and these five areas are what its analysis looks at.